Yuki is comparing two runs of a literature-review agent on Amazon Bedrock. She cannot remember which Claude model each helper used or how its settings were configured, and her notes from that week are incomplete.

List Session Threads, in Claude's beta Managed Agents API on Amazon Bedrock, exposes this inside a thread's `agent` object. In the endpoint's example response, `agent.model` is an object with four fields:

```json
"model": {
  "id": "us.anthropic.claude-sonnet-5-5",
  "effort": {
    "type": "low"
  },
  "inference_geo": "inference_geo",
  "speed": "standard"
}
```

The `id` names the model, here `us.anthropic.claude-sonnet-5-5`. The `effort` field is itself an object with a `type`, so her script reads `effort.type` to get `"low"`. The remaining two are `inference_geo` and `speed`. Yuki calls `GET /anthropic/v1/sessions/{session_id}/threads` for both sessions and lines these fields up side by side.